**From two scopes to eight: example roles for a Zoom integration**

Two scopes, `meeting:read` and `recording:read`, make up the narrowest example role, `viewer`. Adding `user:read` and `meeting:write` yields the `user` role. A `manager` holds `user:read:admin`, `meeting:read:admin`, `meeting:write:admin` and `recording:read:admin`. The widest role, `admin`, has eight: read and write admin scopes for user, meeting, recording and account. These are application-side examples, not Zoom's internal authorization, taken from the `ROLES` object in the Zoom plugin's authorization-patterns reference. The `manager` list reads:

```javascript
    scopes: [
      'user:read:admin',
      'meeting:read:admin', 'meeting:write:admin',
      'recording:read:admin'
    ],
```